**Q: My plan: the wrapper script on our Claude Code self-hosted runner exports short-lived AWS keys, and sessions use them for Bedrock. Good enough?**

Not for long sessions. A wrapper script is the executable the runner starts in place of the Claude Code binary, and credential values it exports aren't renewed while Claude Code runs. A session can outlive its Amazon Bedrock or Agent Platform credential, so use a method that renews itself, such as a file-based web identity like IRSA on Amazon EKS.

Watch for a side effect too. Claude Code reads AWS credentials from its environment, so if the wrapper already exports AWS credentials for other work, Claude Code can sign model requests with them. Self-hosted environments are in public beta on Team and Enterprise plans.